A developer who creates a Claude API key for a short project and later wants it to last longer cannot extend it. The same holds in the other direction, because a Developer API key's duration can't be changed once the key exists. That duration is chosen a single time, while creating the key in the Claude Console, through the setting labeled **Expires**.